**`anthropics/anthropic-sdk-php`**

`anthropics/anthropic-sdk-php` is the GitHub repository of the Anthropic PHP SDK, the library that gives PHP 8.1.0+ applications access to the Claude API. The published package has a different name from the repository: Packagist lists it as `anthropic-ai/sdk`. That package name is the one Composer needs, here installed together with the recommended Guzzle HTTP client.

```bash
composer require "anthropic-ai/sdk" "guzzlehttp/guzzle:^7"
```